**Fields of the Cowork mode and browser pane activities**

The `_enabled` and `_disabled` types of `org_cowork_act_without_asking_mode`, `org_cowork_auto_mode` and `org_cowork_browser_pane` are compliance activities returned by the Claude API's `GET /v1/compliance/activities` endpoint. They cover Cowork's "Act without asking" mode, its "Auto" permission mode and its in-app browser. Each carries only `type`, `actor`, `id`, `created_at`, `organization_id` and `organization_uuid`. None has `previous_value` or `current_value`, which the Cowork Agent activities (`org_cowork_agent_enabled` and `org_cowork_agent_disabled`) do define.